The prompt for a veterinary clinic's intake form tells Claude Sonnet 5.6 to record each visit through a `log_visit` function. The code assumes a call always comes back with well-formed arguments, and it crashes when either assumption fails.

These are two separate problems in the Claude Messages API. First, Claude Sonnet 5.6 rejects forced calls, so `tool_choice` stays at `auto` with an instruction in the prompt. That doesn't guarantee a call, because Claude might answer without the tool. Check for a `tool_use` block, as in this Python `anthropic` SDK line:

```python
calls = [b for b in response.content if b.type == "tool_use"]
```

An empty list means that no call was made.

Second, strict tool use handles argument shape. Adding `"strict": true` to the tool definition makes each completed call match the tool's `input_schema`, the JSON Schema for its parameters. The presence check is still needed.